**Questions and answers on paging through Message Batches with Anthropic's Python SDK**

The Message Batches API runs Claude Messages API requests asynchronously. List results come back in pages, and these answers explain how the Python SDK handles them.

*What is the shortest way to see all my batches?*
Loop over the call itself:

```python
for batch in client.messages.batches.list(limit=20):
    print(batch.id, batch.processing_status)
```

Here `client` is an `anthropic.Anthropic()` instance. The loop continues across pages until it has covered every batch.

*Is that behavior special to batches?*
No. The return value of any `list()` call in the SDK auto-paginates when it is iterated.

*Why did my count come out too low?*
The usual suspect is code that indexes into `.data`. That attribute contains the items of the current page and nothing more, so it is the wrong place to look for the full set.

*My admin tool shows one page at a time. Can I control the fetching?*
Yes. Keep the page object and use its methods:

```python
first_page = client.messages.batches.list(limit=20)
for batch in first_page.data:
    print(batch.id)

if first_page.has_next_page():
    second_page = first_page.get_next_page()
```

Three methods exist for manual control: `has_next_page()`, `get_next_page()` and `next_page_info()`. In this style, reading `first_page.data` is correct, because one page of items is exactly what the tool wants to display.

*Where is the cursor?*
A cursor is the marker of a position in a paged list. On the page object it is `first_page.last_id`.